**`oauth_app_id` determines which caller is accepted**

`oauth_app_id` carries an app's client ID in Linked billing calls (Claude Platform OAuth, a Beta Service), and the caller has to be that app's operator service account. If it isn't, the status check (`GET /v1/user_profiles/{id}`) and the unlink endpoint (`POST /v1/user_profiles/{id}/unlink`) each return `403`. The correct account can be refused as well: a token of the operator service account that's limited to one session also results in `403` on both calls.